**Settings precedence for `env` values in Claude Code**

Settings precedence decides which value wins when several Claude Code settings files define the same variable under `env`. An entry in managed settings, which an admin deploys, overrides one in user or project settings. Project and local settings face a further limit: Claude Code ignores some variables there, among them `CLAUDE_CONFIG_DIR` and the OpenTelemetry exporter variables. Certain OpenTelemetry off values do still apply from those files.